A volunteer who wants to contribute to the Skills Cookbook in anthropics/claude-cookbooks asks which of its three notebooks most needs work and which one can be relied on as a reference.

The project notes in the cookbook's guide, `skills/CLAUDE.md`, recorded the status at the time they were written. Notebook 1, `01_skills_introduction.ipynb`, was complete and tested, with file downloads working. Notebook 2, Financial Applications (`02_skills_financial_applications.ipynb`), was the next priority. Notebook 3, Custom Skills Development (`03_skills_custom_development.ipynb`), was planned to follow Notebook 2. The guide's directory listing marked both the second and third notebooks as WIP.

Going by those notes, the volunteer would study Notebook 1 as the working model and look first at the financial applications notebook, which came ahead of custom skills development in the stated order.